**Planning note: before porting a multi-turn MCP agent to a new platform**

An agent that uses the MCP connector, the Messages API beta through which Claude calls tools on a remote MCP server, has one risk that depends on both model and platform. Three questions sort it out.

**Which model runs the conversation?** Claude Opus 5.6, Claude Sonnet 5.6, Claude Fable 5.2 and Claude Mythos 5.2 treat a change in the server's tools as an edit to the history. Once the tools change, the next request can return a 400. Pinning the tool list prevents it.

**Which platform receives the requests?**

| Platform | Measure | Beta |
|---|---|---|
| Claude API | Pin the tool list | `mcp-client-2026-09-15` |
| Claude Models on Google Cloud (Anthropic managed) | Pin the tool list | `mcp-client-2026-09-15` |
| Elsewhere | Set `thinking.block_binding.prefix_mismatch_behavior: "drop_block"` | `thinking-binding-controls-2026-08-01`, where the platform offers it |

The pinning beta takes the place of `mcp-client-2025-11-20` and goes on every request in the conversation. It also requires each assistant message to be passed back unchanged, including its `mcp_tool_listing` blocks, which code reading `content[0]` must skip. The `drop_block` route works differently: it drops the affected thinking blocks. A team moving to a platform outside the first two rows should confirm that the platform offers that beta before relying on it.

**Which SDK language is involved?** In Go, the typed constant for the `mcp-client-2025-11-20` flag is `anthropic.AnthropicBetaMCPClient2025_11_20`. Any use of the older `...2025_04_04` constant should be replaced during the port, since that constant is deprecated.